**`CLAUDE_CODE_SKIP_AWS_CRED_CACHE`**

`CLAUDE_CODE_SKIP_AWS_CRED_CACHE` set to `1` turns off Claude Code's in-process cache of credentials resolved from the AWS default credential provider chain. Claude Code then resolves the chain on every API request. The change has a consequence for SSO-backed profiles: with the cache off, such a profile requests credentials from IAM Identity Center on every request.

```bash
export CLAUDE_CODE_SKIP_AWS_CRED_CACHE="1"
claude
```